**Feasibility review: five ideas for custom widgets in Claude for iOS**

Each idea below is checked against what a Claude-made Home Screen widget (beta, on Pro, Max, and Ultra) can do.

**1. A payments summary from Stripe.** Not possible as a connected app. Widgets can't use most finance, health, or fitness apps, such as QuickBooks, TurboTax, Credit Karma, Stripe, and Strava, and the widget says so: "Can't use Stripe." That kind of information can still reach a widget through a connector you add yourself, a website, or an email. If the card says it "Can't reach" a connector you added yourself, give the connector a short, plain name and retry.

**2. A view of a spreadsheet.** It depends on where the sheet lives. Google Sheets works. Claude Docs, including its documents and sheets, doesn't. Claude Data, Zapier, Square, Amazon Selling Partner, and connectors that start Claude Code sessions are also excluded.

**3. Data from a website that needs a key.** Uncertain, because some widgets can't use sites that need a key.

**4. A figure that loads new data every minute.** Not a good fit. iOS decides when new data loads. Expect 15 to 60 minutes between loads for a widget you look at often, and possibly longer at certain times, such as at night.

**5. Information about what is nearby.** Possible once you allow location. The widget can send your location to Claude and to the sites you allowed, even while the Claude app is closed. The location is rounded to about one kilometer by default, so an idea that needs more precision requires turning on Exact location on the widget's page.